**Q: Surely the model can work out my tool's expression syntax without me spelling it out? It's just a calculator.**

It may get there, but through an error first. In the sample report of the Claude Cookbook "Tool evaluation" notebook (September 10, 2025, model set to `claude-sonnet-4-6`), the `calculator` tool had empty descriptions. On the compound interest task, the agent first wrote exponentiation with `^` and received an error. It then switched to Python's `**` operator:

```python
10000 * (1 + 0.05/12)**(12*3)
```

That call returned 11614.722313334678. In its feedback, the agent said the `expression` parameter lacked a description of the supported syntax and should state that it uses Python syntax, particularly `**` rather than `^` for exponentiation.